**Comparison: three raw media callbacks in the Zoom Meeting SDK**

A Zoom meeting bot receives raw media through callbacks on delegate classes that it subclasses. The meeting-bots guide in the Zoom plugin for Claude (partner-built, in the anthropics/knowledge-work-plugins repository) uses three of them.

| Callback | Delegate | What arrives | Use in the guide |
|---|---|---|---|
| `onMixedAudioRawDataReceived(AudioRawData *data)` | `IZoomSDKAudioRawDataDelegate` | Mixed audio from all participants | Transcription |
| `onOneWayAudioRawDataReceived(AudioRawData* data, uint32_t node_id)` | `IZoomSDKAudioRawDataDelegate` | An individual participant's audio | Speaker identification |
| `onRawDataFrameReceived(YUVRawDataI420 *data)` | `IZoomSDKRendererDelegate` | Video frames | Saving raw YUV, or real-time processing with OpenCV |

The formats differ. Mixed audio is mono 16-bit PCM at either 16kHz or 32kHz, while video frames come as I420, which is YUV 4:2:0 stored as planar data.

Reading the data differs as well. For mixed audio, the guide forwards three values to a transcription service: `GetBuffer()`, `GetBufferLen()` and `GetSampleRate()`. For video, the guide works out the write sizes from the dimensions returned by `GetStreamWidth()` and `GetStreamHeight()`. It writes width × height bytes from `GetYBuffer()`, followed by (width/2) × (height/2) bytes from `GetUBuffer()` and the same amount from `GetVBuffer()`.

One condition applies to the OpenCV route. Before a frame can be converted for real-time processing, its planes must be copied into a contiguous buffer.